Advisor setups let a cheaper Claude model, the executor, drive the agent loop while a frontier Claude model is consulted on hard decisions. Two conditions make the arrangement pay: a wide capability gap between the models, and an executor that actually consults. Benchmarking should precede adoption. Sweep the effort setting and price the stronger model by itself, because on Anthropic's coding benchmark the flagship pairing landed about on the executor model's own effort curve. The advisor bought roughly what more effort did.